**Decision guide: which TouchDesigner plugin skill applies before building starts**

The TouchDesigner plugin for Claude ships skills whose descriptions state when each one should be used. Four of them concern how work is framed, planned and structured. The questions below match a situation to a skill.

**Is this a TouchDesigner task of any kind?** Then td-general comes first. The description reads, "Load FIRST on any TouchDesigner task, before any other td- skill." It supplies the core conventions and the skill map, including naming, paths, workflow phases, tool preferences and universal pitfalls.

**Will the build involve more than one operator?** Use td-build-planning beforehand. This skill is for planning a build: scouting networks, deciding which operators to use, allocating their positions and dividing the work into phases. It is meant to precede any multi-operator build.

**Does the job create COMPs or set the structure of a project?** That is the territory of td-comp-architecture, the component design skill. Its topics are baseCOMPs, extensions, custom parameters, parent shortcuts and modularity.

**Is Claude starting to build when it should be thinking alongside the user?** The td-colab skill sets a collaborative mode, telling Claude that it is a thinking partner in TouchDesigner, not a builder. Two triggers are named for it: Claude sliding into auto-building, and a need to reset the collaborative frame.

More than one answer can be yes. Structuring a project that contains several operators meets the stated conditions for td-general, td-build-planning and td-comp-architecture together, with td-general loaded before the other two.